A team lead reviewing a colleague's reusable deck-building package wants a short checklist of what it must get right. The ppt-template-creator skill in Anthropic's anthropics/financial-services repository, which creates skills from PowerPoint templates rather than presentations, sets five PPT-specific rules for the skills that it generates.

1. Template in `assets/`: the .pptx file is always bundled.
2. Self-contained SKILL.md: all instructions are embedded, with no external references.
3. No manual bullets: hierarchy comes from `paragraph.level`.
4. Delete slides first: existing slides are always cleared before new ones are added.
5. Document placeholders by idx: these index values are template-specific.

General skill-building practice is left to the separate `skill-creator` skill, so these five rules cover only the PowerPoint-specific patterns.